**How to check a clinical-note-extract record against the skill's rules**

The clinical-note-extract skill, in the healthcare plugin of Anthropic's anthropics/healthcare repository, returns one record per clinical note. These steps apply three failure modes and one input limit from its `failure-modes.md` catalog to a record under review.

1. **Look for a span on every value.** A span is the verbatim text from the note. Rule 5 (cite every value) targets failure mode 8, uncitable values, where a value appears right but has no span. Confirming it would take a full re-read of the note, and that defeats the purpose.

2. **Confirm that the value says what the note says.** Failure mode 4, parametric-knowledge leakage, is the model drawing on its own clinical knowledge despite the instruction to "extract only what the note says." The catalog's signs are a wrong drug indication that has been corrected, a normal range that has been filled in, and a diagnosis inferred from findings. Rule 3 (extract, don't know) forbids these.

3. **Read the assertion on each finding.** Rule 6 (classify assertion) prevents failure mode 5, assertion flattening. Flattened records show nausea-present for "Watch for nausea", chest-pain-present for "No chest pain", and breast cancer in the patient for "Mother had breast cancer". Another reads "Started on lisinopril for hypertension" as hypertension caused by lisinopril.

4. **Account for scan quality.** The skill does not solve OCR (optical character recognition) or scanned-document quality. With a low-quality scan, extraction quality is bounded by OCR quality. Illegible spans should be flagged as follows:

```
null_reason: "mentioned_unclear"
```